`store.connect_timeout_seconds` is a key in the Claude apps gateway config, added in Claude Code 2.1.274 (September 17, 2026), that lengthens the Postgres connect timeout. The default is 5 seconds. In the same release, the boot error for an unreachable database began pointing to `store.postgres_url` and the configured timeout. Gateway boot also began trying the first Postgres connection up to three times before exiting, which meant a database reachable a few seconds late no longer failed the boot.